To time the stages of a Claude for M365 turn in a custom OpenTelemetry collector, read the timestamped events on its spans. A model call marks `first_token`, and `stream_complete` or `stream_error`, on `agent.stream`. Tool calls use `tool_init`, `tool_run`, `tool_result` and `tool_error` on `agent.tool_execution`, though PowerPoint slide workers' calls omit `tool_run`. Summarization logs `compaction_start`, `compaction_complete` and `compaction_error` on `agent.compaction`. Attachments appear as `file_upload` on `agent.query`, and both `agent.query` and `file.upload` can hold `exception`. Together these are the add-in's lifecycle span events.